`keybindingFlavor` changed how `Ctrl+W` behaved in the Claude Code prompt during versions v2.1.238 through v2.1.260. With the value `"readline"`, the shortcut deleted back to the previous whitespace instead of removing only the previous word.

```json
{
  "keybindingFlavor": "readline"
}
```

The setting has been deprecated since v2.1.261 and no longer has an effect, because the prompt's word-editing keys always follow readline conventions.